**Code-based grading**

Code-based grading is an evaluation technique taught in the Claude Academy course "Claude with Google Cloud's Vertex AI". It applies when the AI model under evaluation generates code. In that situation, confirming that a response makes sense covers only part of the job. Code-based grading adds two further checks to the evaluation: whether the generated code has valid syntax, and whether the response follows the correct format.